A customer-managed key comes with a caution for builders of non-promptable Claude offerings, which need product-enforced limits. Using such a key turns off or changes certain features, and structured outputs are on that list with some models. A builder who intends to limit output by having Claude return lookup values through structured outputs should therefore check what the key turns off or changes.